**Got exit code 137 installing Claude Code on macOS. Everyone says 137 means add swap. Should I do that?**

That advice is for Linux, where 137 on a low-memory host usually comes from the out-of-memory killer. For 137 on macOS, the step to take is to open a GitHub issue at https://github.com/anthropics/claude-code/issues. Include your operating system and the full installer output.

Do the same for exit code 134 on Linux and for any other code without a known fix. The `Installation was killed before it could finish` codes that do have one are 137 on Linux (free memory and rerun), 134 on macOS (the `dyld: cannot load` problem), 132 (the `Illegal instruction` problem), and 129, 130 or 143 (an interrupted install that you rerun).